A single unfamiliar warning about Claude secrets appears in the output of a gym chain's workout-plan generator after an SDK upgrade. Plans still come out fine, but the developer had assumed requests were using the token that operations recently added to the server.

They are using the key. When both `ANTHROPIC_API_KEY` and `ANTHROPIC_AUTH_TOKEN` are set and no credential is passed in code, the SDKs for Claude API version `2026-10-21` pick the API key, since a client holds one credential and the key comes first in the lookup order. Each SDK warns once:

- The C# SDK v13 writes to stderr.
- The Go SDK v2 logs the warning.
- The Java SDK v3 writes to `System.err`.

To send the token, unset `ANTHROPIC_API_KEY`, or pass the token in code, which makes the client ignore credentials in the environment:

```go
client := anthropic.NewClient(option.WithAuthToken(token))
```